**I want to try a different system prompt for one run. I assume I have to edit my saved agent and then change it back afterward?**

No edit is needed. The beta Claude API lets you override a Managed Agents agent when you create a session with `POST /v1/sessions`. Pass `agent` as an object with `type: "agent_with_overrides"` and the agent's `id`. You can add `version`, or omit it to get the latest. Then supply any of `model`, `system`, `tools`, `skills` or `mcp_servers`. Each field you provide replaces the agent's value for your use, and the saved agent resource stays unchanged.

```json
{
  "agent": {
    "type": "agent_with_overrides",
    "id": "YOUR_AGENT_ID",
    "system": "Answer in short bullet points."
  },
  "environment_id": "YOUR_ENVIRONMENT_ID"
}
```